**How fsi-strip-profile presents financial data**

The fsi-strip-profile skill, which creates company profile slides in the investment-banking plugin of Anthropic's anthropics/financial-services repository, instructs Claude to always show financial data as native PptxGenJS tables, built with `slide.addTable()`, or as charts. Plain text prose and HTML tables are never to be used. Two patterns are marked incorrect: HTML tables that don't convert properly to PowerPoint, and plain-text notes like the following.

```
Note: FY2024 revenue growth +1.0%, Net Income $5.1B...
```